Lin develops a Model Context Protocol (MCP) server for an internal analytics tool. When the server asks the client to run a prompt, she wants some extra data to travel onward to the company that provides the LLM. So far she has been tempted to paste it into the prompt text.

MCP's `sampling/createMessage` request has a dedicated place for it. The optional `metadata` parameter is a JSON object (type `JSONObject`) to pass through to the LLM provider. It sits in `params` alongside the required `messages` and `maxTokens` fields.

The format of `metadata` is provider-specific, so the shape Lin uses has to match what the provider in question expects. The client also has full discretion over which model it selects. Sampling is deprecated as of protocol version 2026-07-28 (SEP-2577) and remains in the specification for at least twelve months.